**How do I word the conclusion when my cheaper Claude setup clearly saves money but its scores bounce around more than the old one's?**

State cost, mean quality and consistency as three separate findings, because they can point in different directions. A measured migration on a frontier-hard eval ended exactly this way. Its winning model and effort combination got the verdict "cost cut firm, mean quality comparable within noise, NOISIER than baseline". The cost side rested on fresh-run means, 43% below the old-model baseline by the eval harness's ledger. The consistency side came from three fresh confirm runs that scored 11, 6 and 11 of 20, failing the stability condition registered beforehand. A write-up that reported only the saving and the average score would have hidden that weakness.